`endpoint.url_validation` is a Zoom webhook event that gets its own branch in `handleWebhook`, the Express webhook handler from the Zoom plugin for Claude. The handler reads `payload.plainToken`, computes `encryptedToken` as the HMAC-SHA256 hex digest of that token using the secret, and returns both as JSON. This branch runs before signature verification.

```ts
if (req.body?.event === 'endpoint.url_validation') {
  const plainToken = req.body.payload?.plainToken;
  const encryptedToken = crypto.createHmac('sha256', secret).update(plainToken).digest('hex');
  return res.json({ plainToken, encryptedToken });
}
```